`skipWebFetchPreflight` is a Claude Code setting, grouped under privacy and telemetry, that skips the WebFetch hostname check. It is intended for situations when Anthropic is unreachable. The key can go in any settings file: user (`~/.claude/settings.json`), project (`.claude/settings.json`), local (`.claude/settings.local.json`) or the managed settings that an organization deploys.